The shared request wrapper at a real estate listings company attaches the same stack of opt-in headers to every call. Each was added for an early-access feature, some by engineers who have since left, and nobody prunes the list. The listing description writer runs on Claude Opus 4.7 and is being upgraded to Claude Opus 5.6.

Those are beta headers, and cleaning them up is part of the migration. When moving Messages API code to Claude Opus 5.6 from Claude Opus 4.7, Opus 4.6, Opus 4.5 or Opus 4.1, remove the beta headers that the new model doesn't need. The step targets unneeded headers only, so go through the list one at a time instead of deleting everything. Afterward, send the trimmed requests to `claude-opus-5-6` in a development environment before production traffic switches.